**Decision guide: should this task become a prompt on your MCP server?**

Servers that use the Model Context Protocol (MCP) can ship prompts: ready-made, high-quality instructions that work like carefully crafted templates, so clients don't have to write their own from scratch. These questions help to decide which tasks deserve one.

**Is the task central to what the server is for?** Prompts should focus on the server's core purpose. On a server that handles documents, rewriting a document in Markdown qualifies. A task unrelated to the server's domain is a weak candidate.

**Can users already do it without help?** A yes doesn't rule the task out. Someone can type "convert report.pdf to markdown" and get a working result. A tested prompt with specific instructions on formatting, structure and output requirements would probably do much better, and prompts developed and tested by the server's authors are more consistent and higher in quality than improvised requests.

**Does the prompt add something users couldn't easily get alone?** A prompt should represent your expertise in the domain that the server covers. If the draft says little more than the one-line request a user would type, it needs more work before it provides that value.

**How will it fit with the server's tools and resources?** Consider this while drafting. A prompt can direct Claude to a tool by name. A prompt called "format", for instance, includes the line "Use the 'edit_document' tool to edit the document" alongside its instructions to add headers, bullet points and tables.